`ANTHROPIC_CUSTOM_MODEL_OPTION` is an environment variable that Claude Code 2.1.78 added. Setting it puts a custom entry into the `/model` picker. Two optional companion variables, formed by adding the suffixes `_NAME` and `_DESCRIPTION`, are used for how the entry is displayed:

```
ANTHROPIC_CUSTOM_MODEL_OPTION
ANTHROPIC_CUSTOM_MODEL_OPTION_NAME
ANTHROPIC_CUSTOM_MODEL_OPTION_DESCRIPTION
```